**`was not reviewed and did not run` in Claude Code**

A `was not reviewed and did not run` denial means the conversation is too long for the auto mode classifier to check the action, so the action didn't run. Claude Code returns this message to Claude:

```text
<tool> was not reviewed and did not run: the conversation is too long for auto mode's classifier. Claude Code will try to compact the conversation before the next request; if this action is still needed after that, issue it again and it will be reviewed normally.
```

If that compaction succeeds, you don't need to do anything.